**I've managed brand accounts for years, and the slow part is always deciding which comments deserve an answer. Does Bolta's Claude plugin help with that, and at what volume should I reach for it?**

It does, through a component named community-triage in the Bolta for Social Media plugin, which is listed in the Claude marketplace. It takes the comments and mentions waiting for you and sorts them into three groups: reply, leave, or hand to a person. The results are ranked by urgency and by buying interest. As for volume, the listing says to use community-triage when 10 or more reply drafts, comments or mentions are waiting.